Raj opens a channel page in the Claude Tag admin settings to review a support team's setup and finds a banner: "Couldn't load Slack scopes. Reload the page to try again." His first thought is that someone revoked the Slack app's permissions, and he starts drafting a message to the Slack admins.

He can delete the draft. The banner means the request that loads the scope list from Claude's backend failed. It isn't a Slack permissions problem, and his configuration is intact.

The banner can appear on the **Slack** page or on a workspace or channel page, each opened from the **Channels** tab under **Claude's access** at `claude.ai/admin-settings/claude-tag`. On the **Claude's access** tabs themselves, the same failure reads "Couldn't load Claude's access. Try again." and comes with a **Retry** button. Reloading the page or selecting **Retry** usually clears it.